Having no data file to attach is not an obstacle to trying Claude Science, the plugins and interactive viewers for analyzing data and exploring results in a Claude chat. Someone in that position can go to claude.ai/science and open an example session. Sending a message at the end of the example carries it forward as that person's own chat.